After three rounds of prompt tuning, a code-review bot built on the Claude API looks much better on the cases used for tuning. On the cases held back, its score has not moved. The developer wonders whether the held-back cases are simply harder.

The thing to inspect is how the train/test split was made. A healthy gain on train alongside a flat held-out set is the symptom of a split selected by low baseline score. Cases chosen for scoring badly rise on re-run by chance, an effect called regression to the mean. Fixes drawn from those cases also target the tail and miss the population.

If the train cases were picked from the worst baseline results, she should re-draw the split at random, stratified by `tags[0]` (each case's first tag), and confirm that train and test means agree within noise at baseline.